Luis can launch his weather server from a terminal without trouble. He has built it, entered its absolute path in Claude for Desktop's configuration and restarted the app, and still the server doesn't come up there.

One thing left to check is the `command` field in `claude_desktop_config.json`, the file that lists Claude for Desktop's Model Context Protocol (MCP) servers. That field names the program that launches the server, and for a Node-based server the bare word `node` may not be enough. It may need the full path to the `node` executable.

On macOS or Linux, this command prints the path:

```bash
which node
```

On Windows, the equivalent is:

```powershell
where.exe node
```

Luis replaces the value in `"command": "node"` with the printed path, leaves `args` pointing at `build/index.js` by its absolute path, saves, and restarts Claude for Desktop.